**Separate auto-compact windows for different models**

Users who move between models in Claude Code may want a different auto-compact window for each one. Version 2.1.288 made that possible on October 2, 2026 by storing the window per model, which let every model hold on to its own value across switches. The command whose saving behavior changed was `/autocompact`.